**Q: I keep all my notes in Roam Research. Is there any way to have Claude work in there directly instead of me copying things back and forth?**

Yes. The Claude marketplace on claude.com lists a Roam Research connector built for this. Roam Research is an outliner-based, networked note-taking tool in which notes are kept in graphs, and the connector lets Claude read, search and write directly in those graphs. It works with the graphs that you select, so the choice of which ones Claude uses is yours. The listing's own one-line summary is "Let Claude read, search, and write in your Roam graphs."